The Anthropic SDK for Ruby is the official Ruby SDK for the Claude API. It is published as the `anthropic` gem and developed in the GitHub repository anthropics/anthropic-sdk-ruby. Much of its code is produced by code generation from the OpenAPI spec. On top of that generated base sit hand-written parts: helpers under `lib/anthropic/helpers/**` (streaming, tools, input schemas and platform clients), along with credentials, middleware and examples.